A survey tool asks `claude-opus-5-6` to sort comments into bucket A, B or C, and always reads the first item in the response's content. Its tests pass on some comments and break on others.

The order of blocks explains it. In the Claude Messages API, `claude-opus-5-6` has thinking on by default, so a response can open with a `thinking` block. On a simple question it might skip thinking and send only the `text` block. Code should locate the text by its `type`, whatever its position. In Python, with `message` as the response:

```python
answer = next(
    (block.text.strip() for block in message.content if block.type == "text"), None
)
if answer not in ("A", "B", "C"):
    raise ValueError(f"Unexpected answer: {answer}")
print(answer)
```

The `strip()` call trims whitespace, and the membership test confirms an allowed value. A missing text block yields `None`, which fails the same check.